The `-p` flag and `stream-json` output each surface Claude Code's auto mode classifier charge notice ("this session isn't eligible") in their own place. With `-p`, the notice's text goes to stderr. In `stream-json` output it arrives as a `system` warning message, which Agent SDK applications can read from the message stream. Once a notice that names a gateway has been acknowledged, Claude Code can omit the text on that machine for 24 hours.